**We skip `version` on our Claude Managed Agents updates, so nothing should ever collide. Why did a `metadata` value I wrote vanish, and why do we sometimes see 429s?**

Leaving out `version` removes the check, not the collision. The update applies unconditionally, and when two concurrent updates set the same field or the same `metadata` key, the later value is the one kept. Neither caller is told, so another writer may have overwritten your key after you set it.

The 429 is a separate effect: a request can fail that way when too many writes reach one agent at once. To have conflicting edits surface as errors, send the `version` you last read, and a mismatch returns a 409. Claude Managed Agents is in beta.